A product marketer keeps getting feedback like "make it warmer" or "make it more serious" and cannot tell which knob each comment refers to. The Brand Voice plugin for Claude Cowork, from Tribe AI, breaks tone into three independent dimensions in its brand-voice-enforcement skill. Formality is how formal or casual the language is. Energy is how much enthusiasm, urgency or dynamism the content conveys. Technical depth is how much domain expertise or technical detail is included. Because the three are independent, one can rise while another stays low: cold outreach, for instance, runs at High energy with Low technical depth. The skill's Tone-by-Context Matrix combines the three settings for each content type, so the marketer can translate vague feedback into a change on one named dimension.